During a model migration for a Claude API application, an eval can end up measuring how closely the new model copies the old one. This happens when the expected answers came from the incumbent, or from any other model under comparison, and grading checks for a match against them. A rubric or a pairwise judge is the preferred alternative, and human verification of a sample beforehand is another remedy. The `/claude-api build-eval` workflow ties this risk to model-derived gold outputs combined with reference-match scoring.